Automatic retries of refused Claude beta messages calls can be handled by the Anthropic PHP SDK when the provider offers no server-side fallback. The setting is made on the client, and it applies to `->beta->messages` calls. Anyone using `MantleClient` (Amazon Bedrock) or `Foundry\Client` (Microsoft Foundry) must implement the retry in application code instead. For the remaining cases, the value of the client's `requestOptions:` argument is:

```php
[
    'middleware' => [
        new \Anthropic\Lib\Middleware\RefusalFallbackMiddleware([['model' => 'claude-opus-4-8']]),
    ],
]
```

The class doing the work is `RefusalFallbackMiddleware`, and the model string must be the ID that the provider uses.